# True or false? Five claims about Anthropic Python SDK defaults

Decide on each claim about the `anthropic` package before reading its answer.

**1. "A 429 response from the Claude API is always retried."**
False. When a response includes `x-should-retry`, set to `true` or `false`, that header decides and the status code does not. If a retry does follow, the SDK pauses for as long as `retry-after` says, or applies a short exponential backoff.

**2. "A stream can stay silent indefinitely once it has begun."**
False by default. A started stream fails after 5 minutes without data. To lift the limit for one streaming request, pass `None`:

```python
stream = client.with_options(timeout=None).messages.create(
    max_tokens=1024,
    messages=[{"role": "user", "content": "Hello, Claude"}],
    model="claude-opus-5-6",
    stream=True,
)
```

**3. "Setting `timeout` on the client affects streams only."**
False. A client-level `timeout` also changes the limit for non-streaming requests.

**4. "The SDK can object to a non-streaming request because of its expected duration."**
True. It raises `ValueError` when the request is expected to take more than approximately 10 minutes. Either `stream=True` or a `timeout` override, on the client or on the request, turns this error off.

**5. "You must add the `anthropic-version` header yourself."**
False. The SDK sends it automatically, using the API version tied to the SDK's major version. An override is available through `Anthropic(default_headers={"anthropic-version": "My-Custom-Value"})` for all requests, or `extra_headers={"anthropic-version": "My-Custom-Value"}` for one. Doing so might cause incorrect types and other unexpected or undefined SDK behavior.